**Q: How can I tell which parts of my generated brand guidelines are well supported? We've been using the Brand Voice plugin and I want to know what to trust.**

Check the "Confidence Scores" table. The guideline template in Tribe AI's Brand Voice plugin for Claude Cowork rates five areas as High, Medium or Low: Voice Attributes, Messaging Framework, Tone Matrix, Terminology and Language Patterns. Beside each rating the table records its basis, meaning why that level was given, and the number of sources behind it:

```markdown
| Section | Confidence | Basis | Sources |
|---|---|---|---|
| Voice Attributes | [H/M/L] | [why] | [N sources] |
```

The other four rows use the same columns.